Before asking Claude for a quarterly write-up, an operations manager at a nonprofit wants to know what details she should have ready.

The `performance-report` skill in Anthropic's Marketing plugin (knowledge-work-plugins repository) takes five inputs. The first is the report type. The second is the time period, such as last week, last month, last quarter or a custom date range. The third is the data source.

The other two are optional. A comparison period, either the prior period or year-over-year, supplies trend context. A stakeholder audience describes who will read the report, which decides between an executive summary style and a detailed analyst view. If the manager's report is going to the board, she can ask for the executive summary style and name the same quarter of last year as the comparison.